**Claude Tag audit trails**

Claude Tag activity can be audited in five places. The first is the Activity page in admin settings, which has tabs for scheduled work, memory and network events. The second is the memory files kept for each workspace and for each channel that has memory of its own. The third is the attribution on each action Claude takes in a connected tool. The fourth is the audit log of each connected service, where actions appear under the service account you provisioned. The fifth is session transcripts, which you read through the Compliance API on the Enterprise plan.